Anthropic's customer story about Canva names Claude's approachable interface and communication style as key differentiators beyond its technical capabilities. Samantha Garrett, who heads the internal AI Solutions team at Canva, described the employees' impression this way: "People can't pinpoint it, but Claude has this vibe in the way it responds. The way it communicates leaves you feeling warm afterwards."